**Fetching a very long chat in pieces**

Sofia's export script asks for 100 messages and stops, so long conversations end mid-thread. She noticed a code-like string at the bottom of the response and started decoding it to work out where to resume.

The Claude Compliance API's Get chat messages endpoint already supports paging. Its response includes `has_more` (default false), which tells whether more messages exist beyond the current result set, and two cursors, `first_id` and `last_id`. To move forwards, Sofia passes `last_id` as `after_id`. To move backwards, she passes `first_id` as `before_id`.

```bash
curl -G https://api.anthropic.com/v1/compliance/apps/chats/$CLAUDE_CHAT_ID/messages \
    --data-urlencode "limit=100" \
    --data-urlencode "after_id=$LAST_ID" \
    -H 'anthropic-version: 2026-10-21' \
    -H "Authorization: Bearer $ANTHROPIC_COMPLIANCE_API_KEY"
```

She repeats the request until `has_more` is false. She also drops the decoder: both cursors are opaque strings that clients should not parse or interpret, because the format may change without notice.